A one-page document cannot support fine-grained ratings without false precision, so four points per criterion are enough. At the bottom, 0 marks a qualification that is absent or that the evidence argues against; 1 marks little evidence with nothing contradicting it; 2 covers close or adjacent experience; and 3 is reserved for clear evidence meeting or exceeding the role's needs. Anthropic's Small Business plugin uses this scale in the rubric of its hiring-screener skill.